An on-call lead at a company that makes a coding assistant is writing an incident runbook. Most clients rely on a bucket and key that the company holds, while one large client has brought its own. She wants to record how far each kind of storage or key problem would spread.

Enterprise Frontier Safeguards (EFS) on Claude Platform gives different answers for the two arrangements. When the platform's own key or bucket fails, every customer whose traffic uses them is affected. When a key or bucket held by a customer fails, usually only that customer is affected. Her runbook can therefore treat trouble with the company's shared bucket or key as an incident for all clients that depend on it, and treat trouble with the large client's bucket or key as usually limited to that one client.